# Design note: where agent definitions live and when Claude Code reloads them

A Claude Agent SDK application can define subagents in code, through the `agents` parameter of `query()`, or as markdown files in an agents directory. The programmatic approach is the recommended one for SDK applications. Teams that use files should know which changes take effect in a running session.

| Situation | Watched? | After adding or editing a file |
| :- | :- | :- |
| File in `~/.claude/agents/` or `.claude/agents/` | Yes | Loaded within a few seconds, no restart |
| Session started with `--disable-slash-commands` | No | Always restart to load new files |
| File in `.claude/agents/` under an added directory | No | Restart the session |

Added directories come from four places: `add_dirs` in the Python SDK, `additionalDirectories` in the TypeScript SDK, and `--add-dir` or `/add-dir` in the CLI. Their agent files do load, but Claude Code doesn't monitor them for later changes. An agent that is still being revised often is therefore quicker to iterate on in one of the two watched locations, in a session without `--disable-slash-commands`.

The first row has a version exception. Before Claude Code v2.1.329, creating the `agents` directory itself in the middle of a session meant restarting.

Mixing both styles calls for care with names. When code passes an agent to `query()` and a file defines an agent with an identical name, the programmatic one overrides the file. A developer who edits the file and sees no change may suspect a reload failure when the actual cause is the override, so give each definition its own name unless the override is intended.